The FINALIZE BRIEF of `/math-proof:siege`, a skill in the math-proof Claude Code plugin, says the final `proof.md` is read on its own by a referee who cannot open any other file in the run directory. The document must therefore never cite run files: `r*_q*`, `extra_q*`, `*.answer.md`, the verify report, notes or scripts. Every argument it relies on is written out in full, rewritten from the worker files if needed.